**Captions for opened and written printer profiles**

A 3D printing shop's assistant has Claude read and write slicer profiles. The activity feed should say how much of a file was opened and whether a save landed on an existing profile, and the developer has been tracking filenames by hand to guess.

The code execution tool's file sub-tool, `text_editor_code_execution`, reports both. Its `view` command takes a `path` and returns `file_type`, `content`, `num_lines`, `start_line`, and `total_lines`. Values of `start_line` 1, `num_lines` 4, and `total_lines` 4 give the caption "4 of 4 lines, from line 1."

Its `create` command takes `path` and `file_text`, and the result is brief:

```json
{
  "type": "text_editor_code_execution_create_result",
  "is_file_update": false
}
```

`is_file_update` tells whether the file already existed: `false` marks a new profile, and `true` means one was already at that path.